MagicSchool is an AI platform built for K–12 and one of the Education entries in Anthropic's "Powered by Claude" directory of businesses that use Claude. Its listing says it is used by over 6 million educators and offers curriculum-aligned tools, district-level safety and AI literacy for students. Notability, in the same category, is a note-taking toolkit with study features. StudyFetch, also under Education, helps students create interactive study materials, flashcards and quizzes from their course content.